**A skill that goes unused on everyday wording**

Dana maintains a Claude Code plugin with a skill for drafting release notes. Her first test comparison came back flat: the results were about the same whether or not the plugin was loaded.

She ran `claude plugin eval`, the shell command in Claude Code v2.1.269 or later that scores a plugin on test cases with and without it. The gap between the two scores is `Δ`. Hers sat near zero, and the case's `tool_used: Skill` grader, which checks whether the skill was invoked, had failed.

That pairing is the most common first finding. It means Claude isn't picking the skill when a request is worded naturally. Dana should adjust the skill's `description`, rerun from the plugin root, and compare the results:

```bash
claude plugin eval .
```

Each run is a real model call that counts against her plan's usage or API bill.